Loading all relevant material up front can overwhelm the context window once an agent session runs long. The alternative on the Claude API is to have the agent write down what it learns in files and reopen a file only at the moment it is required, which leaves the working context devoted to the current task. The pattern is called just-in-time context retrieval, and Claude 4 and later models get it through the memory tool, whose files the developer's application stores.